**Complete looks instead of single products online**

Showing online shoppers complete looks, where they would otherwise see individual products, is the approach one brand took to make shopping on the web more personalized. Claude is what the offering uses to do this. The brand is J.Crew, and the name of the offering is Style Advisor.